**Replacing `enumNames` in MCP elicitation schemas**

The `enumNames` property is non-standard in JSON Schema, and a proposal for the Model Context Protocol (MCP) called for deprecating it in favor of 2020-12 compliant patterns. That effort was directly enabled by another decision: SEP-1613 (created 2025-10-06) made JSON Schema 2020-12 the default dialect for embedded schemas, including the elicitation `requestedSchema` field. The proposal that targets `enumNames` is SEP-1330, Elicitation Enum Schema Improvements.